`ip_allowlist_duplicate_range` is the 400 code that the Claude Admin API's beta IP allowlist endpoints return when two entries describe the same network. Keep a single entry for the network returned in `ip_range`. The API also normalizes what it stores, which matters when you compare the list with a local copy:

| Sent | Stored |
| --- | --- |
| `203.0.113.5/24` | `203.0.113.0/24` |
| `203.0.113.5` | `203.0.113.5/32` |
| `2001:DB8:0:0::/48` | `2001:db8::/48` |